# Exclusions that srt cannot close on Windows

On Windows (alpha), Anthropic Sandbox Runtime (srt) runs sandboxed commands under a sandbox account and can grant the sandbox group read access to parts of the user's profile. Stores of credentials, keys and tokens are exclusions, which srt protects by writing a deny to their access lists. The exclusion list covers known stores. It does not need to cover all of `AppData`: an application's directory there is unreadable unless the list of readable directories names it or the user adds it, so only a store inside a readable directory needs excluding.

Sometimes the deny cannot be written. If the object's own access list also lets the sandbox account read it, srt marks it `unprotected`. The account could read such a path before the grant and could read it without the grant, because it can open any path whose own access list admits it, whatever the directories above say. Only the owner or an administrator can close it. The session starts, and `SandboxManager.getWindowsProfileReadWarnings()` returns `profile_exclusion_unprotected` with the paths, a warning the srt README says to show.

A session also starts when the readable entry is one that srt wrote itself. The README's reasoning is that refusing every session over an object the user cannot change "would cost the sandbox and close nothing", and that a per-command deny would have to be written to the same access list.

These findings are not frozen at grant time. `srt-win profile status` re-examines each exclusion whose deny could not be written: one opened up since the grant appears as `unprotected` at the next session start, and one that has become deniable is denied by the next grant run. A grant reads as incomplete only when a run was cut short.